**Q: Quick check before I migrate: does `computer_20251124` work with Claude Opus 5.5?**

Not on the Claude API. Claude Opus 5.5 doesn't accept the `computer_20251124` version of the computer use tool, and including that version's beta header makes no difference. The request fails with a 400 `invalid_request_error` that begins:

```text
'claude-opus-5-5' does not support tool types: computer_20251124.
```

Plan to change the tool version as part of the move, because the request has to carry a version that the model accepts. The full error message helps here: it lists the accepted tool types after the words `Did you mean one of`. On models that support the computer use toolset, `computer_toolset_20260801` is the replacement for `computer_20251124`, along with some further migration changes.